**"Managed by your organization" on the Plugins page**

**Managed by your organization** is the label that Claude Desktop on 3P puts on a plugin marketplace that an administrator has configured. Such a marketplace, a catalog of Claude plugins, gets a section of its own on the **Plugins** page. If a user has added a marketplace with a matching `repo`, `url`, or `name`, the organization's marketplace replaces it.